**Q: My Claude response stopped with `stop_reason: "tool_use"` and there's no final answer. Did the request fail?**

Nothing failed. In the Claude Messages API, `stop_reason: "tool_use"` means Claude determined that a tool call is needed and is waiting for you to supply the tool's result.

The call itself is in the response's content array, as a block of type `tool_use`. That block has three parts you need: `name`, the tool being called; `id`, a unique identifier for this call; and `input`, the structured arguments. For a `create_calendar_event` tool, the input could look like this when printed in Python:

```text
{'title': 'Sync', 'start': '2026-03-30T10:00:00', 'end': '2026-03-30T10:30:00', 'attendees': ['alice@example.com', 'bob@example.com']}
```

Run the tool with that input, then send the output back in a `tool_result` block that references the `id`.